A two-turn exchange with thinking in the Claude Messages API takes four steps in the Python SDK. Send the opening question to `claude-opus-5-6`, add the unchanged response to the history as the assistant's turn, add the user's next message, and send the longer history with thinking configured as before. The step that keeps Claude's earlier reasoning is `messages.append({"role": "assistant", "content": first.content})`.

```python
client = anthropic.Anthropic()

messages = [
    {
        "role": "user",
        "content": "On a $120 jacket, should 25% off or a $15 coupon come first?",
    }
]

first = client.messages.create(
    model="claude-opus-5-6",
    max_tokens=16000,
    thinking={"type": "adaptive"},
    messages=messages,
)

messages.append({"role": "assistant", "content": first.content})
messages.append({"role": "user", "content": "What if the coupon is $30?"})

second = client.messages.create(
    model="claude-opus-5-6",
    max_tokens=16000,
    thinking={"type": "adaptive"},
    messages=messages,
)

for block in second.content:
    if block.type == "text":
        print(block.text)
```